**Q: We're drafting a device study with Anthropic's clinical-trial-protocol skill. I take it every device protocol gets a predicate device write-up?**

Not every one. The predicate device part is written only if the 510(k) pathway applies. In the clinical-trial-protocol skill of Anthropic's healthcare plugin, the Device Background is subsection C of the protocol Background for devices, and it has four parts:

1. Device description: size, materials, components, principle of operation, intended use per proposed labeling, and an Instructions for Use summary
2. Regulatory classification
3. Predicate device(s), meaning the devices to which the study device is compared for substantial equivalence, if the pathway is 510(k)
4. Clinical experience with predicate or similar devices

Drug and biologic protocols get a Drug Background in this position instead.